**Moving from Claude Sonnet 4.6 to Claude Sonnet 5.6. Is Anthropic's prompting guidance one-size-fits-all?**

*Experienced dev here. I don't need another beginner intro, and I figure that's all an official guide offers.*

It goes further than the basics. Anthropic's Prompting best practices guide, part of the Claude Platform docs, holds two kinds of material: general prompting guidance for Claude, and model-specific guidance tied to particular models. Since you already know the general techniques, the model-specific material is the part to look through as you revisit your prompts. Someone newer on your team can use the same guide to learn the general advice first. For the move to a newer model itself, Anthropic's Migration guides are a separate resource.